**Asked after a copy-paste:** I reused `tool_use_id` from my approval payload when returning tool output. Same key for both?

**Answer:** The keys differ in Claude Managed Agents (beta), though both hold the `id` of the `agent.custom_tool_use` event. `user.tool_confirmation`, your allow or deny decision, uses `tool_use_id`. `user.custom_tool_result`, the tool's output, uses `custom_tool_use_id` and carries `content`:

```python
try:
    client.beta.sessions.events.send(
        session_id,
        events=[
            {
                "type": "user.custom_tool_result",
                "custom_tool_use_id": event.id,
                "content": [{"type": "text", "text": result}],
            },
        ],
    )
except anthropic.BadRequestError as error:
    print(f"  Answer to {event.name} refused: {error.message}")
```

The `try` block in this Python example is there because the server can refuse a result that comes late. Catching `anthropic.BadRequestError` lets your event loop report the refusal and carry on reading the stream.